**Serving the MCP Inspector web UI over `https`**

An `https` web UI in the MCP Inspector needs two PEM files: a private key and its certificate, which may be a chain. Their paths go in the environment variables `INSPECTOR_TLS_KEY_PATH` and `INSPECTOR_TLS_CERT_PATH`, and both must be set. Mistakes cause an error at startup instead of a switch to plain `http`. That applies when only one path is given, when a file cannot be read, and when key and certificate do not form a usable pair. A variable left blank is treated as not set.